**Deciding how deep and how often Claude Code Review runs**

Two settings drive spend on Code Review, Claude's review of GitHub pull requests: the review level and how often reviews run. A higher level costs more, and more frequent reviews cost more. An Owner or Claude Ship admin of the Claude organization controls both in **Organization settings > Claude Ship** on claude.ai.

**Start with frequency.** A newly added repository is set to review after every push, the option that produces the most reviews. To run fewer, change the repository's **Review runs** setting, or set the timing for a whole GitHub organization.

- Keep **After every push** if you want new issues caught as a pull request evolves and threads auto-resolved when flagged issues are fixed.
- Choose **Once after PR creation** if a review when the pull request is opened, reopened, or marked ready for review is enough.
- Choose **Manual (@claude review)** for high-traffic repositories where you want to opt specific pull requests in. Reviews then run on request.

**Then pick thoroughness.** The default review level covers the Claude organization, and individual repositories can override it. Quick is the fastest and cheapest pass, Standard is the default and balances depth, speed, and cost, and Deep takes the longest and costs the most.

**Adjust your setup test to match.** On the starting setting, a test pull request that is ready for review gets a **Claude Code Review** check run within a few minutes. If you have already switched the repository to Manual, comment `@claude review` on the test pull request to start that first review.